**I read that `"enabled"` is deprecated, so should I put Claude Opus 4.5 on adaptive thinking?**

Not on that model. Claude Opus 4.5 returns a 400 error for `thinking` type `"adaptive"`, and Claude Haiku 4.5 behaves the same way. The advice to prefer `"adaptive"` covers models that accept both values, and these two don't.

For Claude Opus 4.5 and Claude Haiku 4.5 on the Messages API, the single route to thinking is extended thinking: set `type` to `"enabled"` and include `budget_tokens`, the required token budget that Claude thinks against. Leave the `thinking` field out and neither model thinks. Both also accept an explicit `{"type": "disabled"}` if you prefer to state in the request that thinking is off.